**Upgrade memo: moving our Bedrock form-filling agent off Claude Sonnet 5.5**

*Request.* Our agent fills in web forms using the browser toolset class in Anthropic's Python SDK, on Amazon Bedrock with Claude Sonnet 5.5. The product team asked to try Claude Sonnet 5.6.

*Finding.* The browser and computer use SDK toolsets are still in beta, work through the Messages API, and are limited to select models, with a list that varies by platform. Bedrock's list has ten entries: Claude Fable 5.1 and 5, Claude Mythos 5.1 and 5, Claude Opus 5.5, 5 and 4.8, Claude Sonnet 5.5 and 5, and Claude Haiku 5.5. Sonnet 5.6 is absent, along with Claude Fable 5.2, Claude Mythos 5.2 and Claude Opus 5.6.

*Option A: change platform.* Claude Platform on AWS is a separate offering with its own list of eleven models: Claude Fable 5.2, 5.1 and 5, Claude Opus 5.6, 5.5, 5 and 4.8, Claude Sonnet 5.6, 5.5 and 5, and Claude Haiku 5.5. It has the model we want. It lists no Claude Mythos version, so the Mythos 5.1 trial that another group runs with the toolsets on Bedrock couldn't follow us there.

*Option B: stay where we are.* Claude Sonnet 5.5 is one of six models listed on every supported platform: the Claude API, both Google Cloud offerings, Amazon Bedrock, Claude Platform on AWS and both Microsoft Foundry hostings. The other five are Claude Opus 5.5, Claude Opus 5, Claude Opus 4.8, Claude Sonnet 5 and Claude Haiku 5.5.

*Recommendation.* Keep production on Bedrock with Sonnet 5.5, and evaluate Sonnet 5.6 on Claude Platform on AWS.